The `--purge` flag makes a Windows uninstall of the now-closed Claude Science desktop app destructive:

```
claude-science uninstall --purge
```

This command removes the program and permanently deletes the member's data along with `%LOCALAPPDATA%\ClaudeScience`, the folder for launch logs and state. Leave `--purge` out of removal scripts unless deleting the member's work is the intended outcome.